Strict request validation is about to go live on the model gateway at an online pet-supply shop: any body field missing from an approved list will be refused. The developer of the shop's returns agent, which runs on self-hosted Claude Managed Agents, is reviewing that list.

She needs `metadata.user_id` on it. The server sends this field on calls to the Claude API, to Microsoft Foundry, and to a model gateway that accepts the same requests as the Claude API. Its value is the label `cma-server`, or the identifier set in `inference.metadata.user_id`. On those calls, a proxy or gateway of your own must accept the field in the request body. If it rejects the field, every model call fails.

Forwarding matters too: when a gateway or proxy passes a call on to another provider, `metadata.user_id` can go with it.